**"Treat Claude like an engineer"**

"Treat Claude like an engineer" is prompting advice for Claude Code from Anthropic's agentic coding guide. The developer asks whether a teammate would understand exactly what is being requested, based on the prompt alone. If the answer is no, the developer anticipates the questions the teammate would raise or the details they would want before starting, and gives those to Claude proactively. The guide adds that, as with any AI agent, the right structure, contents and order are critical for optimal results.